**Why a shape can be missing from a `pptxgenjs` slide**

A script that positions shapes for a 13.3" wide canvas can lose them if it runs on the `pptxgenjs` default, which is only 10" × 5.625". According to Anthropic's `pptx` skill in the anthropics/skills repository, out-of-range coordinates are written to the file as given, with no clamping, leaving the shape off the slide. The smaller default is named `LAYOUT_16x9`, and the 13.3" × 7.5" canvas is `LAYOUT_WIDE`. The choice between them is made through `pres.layout`, before any slide is added.